If a project in claude.ai chat or Cowork keeps conversations and reference files together but lacks threads and a Project coordinator, it belongs to the older kind. The newer Projects feature of Claude Code, in public beta for Pro, Max, Ultra, Team, and Enterprise plans, has Claude run tasks as parallel threads. The older, thread-free kind is called a classic project.